The Claude Code extensions for VS Code and JetBrains are available in a Claude Enterprise organization with the HIPAA configuration applied, and their sessions get that configuration. They are nevertheless not covered under Anthropic's Business Associate Agreement (BAA). The extensions do run on a member's computer, but Claude Code (local mode) includes only the terminal and the Code tab of Claude Desktop. Protected health information (PHI) should be kept out of them.